On her first day, a junior developer is told that the team keeps its coding assistant add-ons in a shared repository and that she should pull in the ones she needs. The repository is a Claude Code plugin marketplace, a curated collection of plugins that developers can discover and install. Using it takes two steps inside Claude Code. First she adds the marketplace, replacing the placeholder with the user or organization and the repository name her team gave her:

```
/plugin marketplace add user-or-org/repo-name
```

Then she opens the plugin menu, where she browses the plugins and installs her choices:

```
/plugin
```